**One set of prompts and skills, two surfaces**

A legal team may want to install an agent in Claude Code today, while a platform team wants that agent running behind its own workflow engine. To serve both from one source of truth, Anthropic makes each deploy manifest point at the plugin's canonical system prompt and skills. The plugins sit in vertical directories at the repository root, and the Claude Managed Agent templates sit in `managed-agent-cookbooks`. This is the layout of anthropics/claude-for-legal, which sums it up as "Same agent, same skills — pick your surface."